**`CLAUDE_PROJECT_DIR` for MCP servers in worktree sessions**

`CLAUDE_PROJECT_DIR` is the variable that points each MCP (Model Context Protocol) server at the folder it starts in. In a Claude Desktop Code tab session with **Worktree** on, stdio MCP servers from `.mcp.json`, `~/.claude.json`, and plugins start in the main checkout, so the variable points there, not at the session's isolated Git worktree. Some sessions start the servers in the worktree instead, such as an SSH session opened on a subfolder of the repository, and then the variable points at the worktree folder where the server started.